Connecting to callmemcp.com and placing calls or texts to the user's own phone are handled by two separate items in one Claude marketplace plugin. The connection is the job of Callmemcp, written with a capital C. The calling and texting through CallMeMCP belong to callmemcp, written in lowercase, which does this work with the callmemcp MCP tools. Both items are listed as included in CallMeMCP Phone.